**Why editing turn three can break turn twenty**

A developer fixes a typo in an early message of a long Claude API conversation, and the next request returns a 400 error. With preserved thinking, on a model such as Claude Sonnet 5.5, thinking that follows an altered message, system prompt, or tool list can become invalid. The test that the request fails in this case is called the prefix check. To pass it, resend the earlier content untouched, state the correction as something new at the end of the conversation, and carry that addition forward on each request that follows.